**Q: I've got a thread in one of my personal Claude projects that I'd like a friend to look at. I heard I can just send a link, but that they'll have to be signed in. True?**

That matches what the Claude changelog describes. In a beta feature, you can share a thread from a personal project by link, and signed-in viewers can read it.

So there are three things to know before you send it. The feature is in beta. The thread comes from a personal project. And the access the changelog describes is reading, by viewers who are signed in, so your friend should sign in to read the thread you share.